**I'm new to MCP tunnels in Claude Enterprise. What port do I open between the tunnel stack and my own MCP servers? Is it 443 like everything else?**

There is no fixed port for that hop. The component that reaches your MCP servers is `mcp-proxy`, the tunnel stack's proxy, and it connects at runtime using whichever ports and protocols you configured in your routes. Look at your route configuration, then make sure the network lets `mcp-proxy` reach each MCP server on the port and protocol listed there. The TCP 443 figure you've seen belongs to the other connections, such as the tunnel client's connections to Anthropic's relay hostnames and the setup component's connection to `api.anthropic.com`.